Claude 101, the Claude Academy course on working with Anthropic's AI assistant Claude, builds every lesson from two components. The first is a video that brings the lesson's concepts to life. The second is a written lesson that learners use to keep working through the same ideas. Both parts appear in each lesson of the course.